**Capping how far delegation goes**

An engineering manager, Dana, finds that tasks her team gives Claude Code get passed from helper to helper further than she likes. Adding "don't delegate too much" to prompts feels unreliable.

Claude Code has a setting for this. Subagents, the assistants that handle delegated tasks, can by default nest three layers below the main conversation, and the `CLAUDE_CODE_MAX_SUBAGENT_SPAWN_DEPTH` environment variable sets a different number of layers. This entry in `settings.json` caps nesting at two:

```json
{
  "env": {
    "CLAUDE_CODE_MAX_SUBAGENT_SPAWN_DEPTH": "2"
  }
}
```

With `2`, Dana's subagents can delegate to a second layer, and that second layer can't use the `Agent` tool to delegate further. If she wants subagents not to delegate with the `Agent` tool at all, she sets the variable to `1`.